**Hey all, my receipt-scanning side project sends phone photos straight to the Claude API, and some uploads bounce with a 413. What do I change?**

Shrink the photos before you send them. A 413 Request Too Large from the Claude API has two causes: the request body exceeds the maximum size, or the image data is too large. Full-size phone photos point to image data, so compress or resize them.

The general remedy is to reduce the input. If your app also resends earlier turns, truncate the conversation history, and if it attaches large documents, split them into chunks. The error type is `request_too_large`, which is not retryable. Input beyond the model's context window is a different error, a 400 `invalid_request_error` with the message `prompt is too long`.